A technical writer for a customer-feedback analytics product needs a help article describing what buyers see after choosing to pay for Claude usage themselves. The product uses Linked billing (beta, under Claude Platform OAuth), whose approval flow on `auth.claude.com` has four screens:

1. **Select an organization:** the person picks the Claude organization to link.
2. **How it works:** they read that the organization pays for this usage at its own rates, then click **Continue**.
3. **Set a monthly spend limit:** they enter the app's spend cap in whole US dollars, or click **Continue without a limit** and confirm.
4. The last screen: they review what the app can do, cap included, and click **Link and authorize**.

The app's name and a **Cancel** button appear on all of them. The article should add that the first screen is skipped for someone in only one Claude Platform organization.